**Q: Has Presien's leadership said anything about AI making things up on a job site?**

A: Yes. Mark Richards, CEO of Presien, said: "In a safety-critical industry, a hallucinated insight is potentially dangerous." A hallucinated insight is one the AI has made up. The remark appears in Anthropic's case study on Presien, a company whose computer vision models detect hazards on heavy machinery in construction and mining. The case study gives it alongside a mention of the architecture that MCP gave Presien's team. In Presien's /loop platform, Claude reaches detection events, telemetry, safety policies and regulations through MCP servers.